The thumbs down button lets a user of Claude, Anthropic's AI assistant, tell Anthropic that a particular response was unhelpful. It relates to one specific response. Claude can occasionally produce incorrect or misleading answers, known as hallucinations, and the button offers a way to flag an answer like that. Thoughts or suggestions can also go to Anthropic by email at feedback@anthropic.com.